On release day, Hana raised the number in her Claude Code catalog to `2.0.0`, yet a tester who installed the plugin ended up with `1.4.0`. The plugin lives in a folder inside the same marketplace.

A version can appear in two places: the entry in `marketplace.json` and the plugin's own manifest, `plugin.json`. Her entry uses a relative-path source:

```json
{ "name": "invoice-tools", "source": "./plugins/invoice-tools", "version": "2.0.0" }
```

For a relative-path entry, `plugin.json` wins at install time when the two differ, and hers still said `1.4.0`. `claude plugin validate <path>` reports the mismatch as a Warning on `plugins[i].version`: `Entry declares version "x" but <path>/plugin.json says "y". At install time, plugin.json wins`. Hana updates the version in the plugin's `plugin.json` so that both files say `2.0.0`, and the Warning goes away.